A cookbook publisher's layout agent returns a 400 error ever since a developer added `{ "type": "wait_20261101", "name": "wait" }` to `tools`, so that Claude could keep editing recipes during long PDF exports.

That entry is the wait tool, part of async tools on the Messages API. Two conditions are worth ruling out first, because each makes the API return a 400 error for a request that has the wait tool, a running result (`status: "running"`), or a late result (any later `tool_result` for the same call):

- The model is older than Claude Opus 4.8.
- The organization has HIPAA readiness enabled. Async tools aren't available to such organizations.

Here the agent was still pinned to an older model, and changing `model` to a supported one such as `claude-opus-4-8` or `claude-sonnet-5-6` removes that cause. Switching models doesn't help in the second case.